During a live online lecture series, Dana runs things behind the scenes from a Mac. She wants one screen for keeping the session in order and arranging what appears, and she might later want to send instructions while the session is running. Her developer finds a match among the macOS Video SDK scenarios in the Zoom plugin, a partner-built Claude plugin in anthropics/knowledge-work-plugins on GitHub. The scenario is the broadcast control workstation: a host dashboard for session moderation and layout control. It also lists command channels for runtime operator commands, that is, commands an operator issues during a session. Those channels are optional in the scenario, so the developer can plan the moderation and layout dashboard as the core and include command channels only if Dana needs them.